Controls for a binder screen are run under conditions identical to those of the designs they sit beside. Programs, settings, target construct, alignment, seeds and the best-of-n rule all stay as the design session had them. Scores are shown per program and as a combined value next to the design panel's range, laid out like the Part 3 table in `rubric.md`. Anthropic's Binder Gauntlet back-tests page sets these rules for reproducing its control test on a new target.